**Q: New to this. I haven't turned on any beta features. Where would a "batch your tool calls" sentence for Claude Fable 5.1 even go?**

Put it inside the user message that returns your tool results, as a text block placed after the `tool_result` blocks. The order is results first, sentence last. The sentence is:

```text
First privately list what you need next; then request every item that doesn't depend on another's result in this one response.
```

This placement is the alternative to a turn-scoped system message, a `role: "system"` entry with `clear_at: "next_user_message"` that needs the beta header `mid-conversation-system-clear-at-2026-08-21`. Either route nudges Claude Fable 5.1 to request independent calls together in coding and computer-use loops, where it might otherwise issue them one per turn.